The developer of a podcast-production assistant wants to attach sample calls to its tools and has blocked out an afternoon to move the Python code over to the beta client. The assistant uses a hand-written `trim_clip` tool, one Anthropic-defined client tool and one server tool.

That migration is unnecessary. On the Claude API, `input_examples`, the array of sample inputs that shows Claude how to call a tool, is a plain field on the normal `tools` entry. It needs no beta header and no beta namespace, so the existing `client.messages.create(...)` call stays as it is.

What does matter is the kind of tool. Examples work on user-defined tools such as `trim_clip` and on Anthropic-defined client tools. They do not work on server tools, nor on the computer use and browser use toolsets. The developer adds `input_examples` to the first two tools and leaves the server tool's entry alone.